# Worked example: porting a setup script to the Anthropic Go SDK

A team has a setup script that makes raw HTTP requests to the Claude API's skills and files endpoints, and wants to rewrite it with the Anthropic Go SDK (anthropic-sdk-go). The script makes five requests: POST /v1/skills, GET /v1/skills/{skill_id}, GET /v1/skills, DELETE /v1/skills/{skill_id} and POST /v1/files.

The four skill requests map to methods of `client.Skills`. Creation becomes `client.Skills.New` with `anthropic.SkillNewParams`, and retrieval becomes `client.Skills.Get` with a `skillID string` and `anthropic.SkillGetParams`. Both return `(*anthropic.Skill, error)`. Listing becomes `client.Skills.List` with `anthropic.SkillListParams`, and deletion becomes `client.Skills.Delete` with a `skillID string` and `anthropic.SkillDeleteParams`.

The file request follows a different naming pattern: POST /v1/files is `client.Files.Upload`, which takes `anthropic.FileUploadParams` and returns `(*anthropic.FileMetadata, error)`.

With `ctx` as a `context.Context` and the params values already filled in, the calls are:

```go
created, err := client.Skills.New(ctx, newParams)            // *anthropic.Skill
fetched, err := client.Skills.Get(ctx, skillID, getQuery)    // *anthropic.Skill
page, err := client.Skills.List(ctx, listParams)             // *pagination.PageCursor[anthropic.Skill]
deleted, err := client.Skills.Delete(ctx, skillID, delBody)  // *anthropic.DeletedSkill
meta, err := client.Files.Upload(ctx, uploadParams)          // *anthropic.FileMetadata
```

The error checks after each call are omitted here for brevity.

Next, the team looks for error types related to skills and finds `SkillNameTakenErrorDetails` in the SDK's `shared` package. It is one of many response types there whose names end in `ErrorDetails`, alongside `SandboxEgressRestrictedErrorDetails`, `RequestBodyTooLargeAfterDecodingErrorDetails`, `RampLimitExceededErrorDetails`, `OrganizationOnHoldErrorDetails`, `InferenceGeoRequiredErrorDetails`, `EnforcedSpendLimitReachedErrorDetails`, `CMEKKeyDisabledErrorDetails` and `ClaudeCodeVersionTooOldErrorDetails`. The same package defines the union type `shared.ErrorDetailsUnion`.